**For ages I've forced a tool call just to get predictable JSON out of Claude. What's the right approach now that I use thinking?**

Split it into two needs. For reasoning ahead of the call, leave `tool_choice` on `auto` and state in your prompt when Claude should call the tool. Forcing the call with `any` or `tool` works against you in the Claude API: adaptive thinking then responds with the call and no thinking block, deprecated extended thinking returns a 400 error, and models without forced tool use support reject the request.

For a dependable shape, reach for the features built for it. Strict tool use and structured outputs are the ways to guarantee the shape of the tool input or of the answer.